**When a skill step works better as code**

Certain steps in a custom skill come out more dependably when a program performs them than when they are described in prose. Checking that text stands out enough from its background color is one: a short Python program can compute the contrast ratio and print `OK` or `LOW`. Claude executes such code as it works through the skill. The optional folder for it is `scripts/`, and `SKILL.md` says when to run it:

```markdown
4. Before you finish, run `python3 ${CLAUDE_SKILL_DIR}/scripts/check_contrast.py` on any color pairs you chose.
```